`stop_details` accompanies refusals in the Claude Messages API. When a response has `stop_reason: "refusal"`, it also includes this object, which identifies the policy category that triggered the refusal. The behavior holds on every model. The two fields therefore serve separate purposes: `stop_reason` shows that the response is a refusal, and `stop_details` shows which category of policy was involved.